# How to let Claude Code fetch server-managed settings through a proxy

Claude Code downloads server-managed settings (organization policy on Claude for Teams and Claude for Enterprise plans) from `api.anthropic.com`. These steps apply when developer machines reach that host only through a proxy.

**1. Don't rely on the server-managed `env` block for the proxy address.** Claude Code holds back a cached `HTTPS_PROXY` value until the server confirms the payload for the session, so the cached value can't serve the confirming fetch. The same holds for other proxy and TLS variables, including `NODE_EXTRA_CA_CERTS` and the mTLS client certificate pair `CLAUDE_CODE_CLIENT_CERT` and `CLAUDE_CODE_CLIENT_KEY`.

**2. Set `HTTPS_PROXY` in one of three places:**

- An endpoint-managed `env` block, delivered to the device through MDM or `managed-settings.json`. This option requires Claude Code v2.1.223 or later.
- The shell environment.
- User settings.

In `managed-settings.json`, with a placeholder address:

```json
{
  "env": {
    "HTTPS_PROXY": "http://proxy.example.com:8080"
  }
}
```

**3. Set it even when `ALL_PROXY` exists.** `HTTPS_PROXY` should be defined even if `ALL_PROXY` already names the same proxy.

**4. Account for caching proxies.** The settings request carries a `Cache-Control: no-cache` header, which is there so that intermediate HTTP proxies don't answer with a stale response.

**5. Check delivery.** Start Claude Code with a debug log, then search that log for `Remote settings`:

```bash
claude --debug-file <path>
```

**6. Confirm connectivity before enforcing fail-closed startup.** With `forceRemoteSettingsRefresh` set to `true`, a session that fetches server-managed settings waits for a fresh fetch and exits if it fails. If network policy leaves `api.anthropic.com` unreachable, users cannot start Claude Code.